**Why a verification code appears during Claude Console login**

Seeing a verification code instead of your logged-in Claude Console account means that the login email was opened on a different device from the one that asked for it. The code belongs on the requesting device: if the request came from a web browser and the email was read on a phone, type the code on the device with the browser. What generates the code is a click on the email's "Sign in to Claude Console" button.